**The PowerPoint entry in `container.skills`, value by value**

`{"type": "anthropic", "skill_id": "pptx", "version": "latest"}` is an entry for the `container.skills` list, where a Claude Messages API request specifies its Agent Skills. Each pair contributes one piece of the selection:

- `type: "anthropic"` indicates a Skill managed by Anthropic.
- `skill_id: "pptx"` is the identifier of the PowerPoint Skill, which creates and edits presentations.
- `version: "latest"` sets the version to the most recently published one.

Taken together, the object requests the newest published version of Anthropic's PowerPoint Skill.